**Avoiding a second CA on a multi-host Docker Compose MCP tunnel**

A second certificate authority on the tunnel and a replaced host certificate are what can result when MCP tunnel setup runs on a host that was added to a Docker Compose install in Claude Enterprise. To avoid both outcomes, keep setup off added hosts and run it solely on the first host. A research preview tunnel in claude.ai needs release 3.0.0 or later before the setup repair steps apply to it.